**Is advisor setup the same in the Messages API and Managed Agents?**

*I've got the advisor working in the Messages API and am moving to Claude Managed Agents. Do I copy the tool definition over, caps included?*

No, the two products configure the advisor (beta) differently. The advisor is the higher-intelligence model that your executor model consults for guidance. With the Messages API, you turn it on by adding a tool of type `advisor_20260301` to the request's `tools`:

```python
tools=[{"type": "advisor_20260301", "name": "advisor", "model": "claude-opus-5-6"}],
```

With Managed Agents, you set `advisor` in the agent's `multiagent` block instead. The caps don't come along: Managed Agents has no `max_uses` or `max_tokens` options for the advisor. Those two parameters, which limit advisor calls and advisor output, belong to the Messages API tool definition.